**How does the Claude status page work out its uptime percentage? Is it just counting outages?**

Not for its newer measure. On December 11, 2026, Anthropic announced that it was rolling out a different way of measuring uptime on the Claude status page. Uptime there is now calculated from the share of requests that succeed in each five-minute window. Before that announcement, the figure was derived from posted incidents, meaning the problems reported on the status page. Under the newer method, the input is the outcome of the requests themselves: time is split into five-minute windows, and within each window the proportion of successful requests is what feeds the uptime number.